Thousands of family letters need summaries for a genealogy site, and the shell script that sends them to the Claude API is expected to run for hours. It reads a token from the `ant` CLI login once, at the top, and stores it in an environment variable.

That design will outlast its credential. An `ant` OAuth token is short-lived, and nothing refreshes a copy passed through an environment variable. The script has to run `ant auth print-credentials` again before the token expires. The command refreshes the token itself when that is needed, so repeating it is the whole fix:

```sh
for f in letters/*.txt; do
  set -a; eval "$(ant auth print-credentials --env)"; set +a
  python my_script.py "$f"
done
```

Each Python SDK process picks up a current `ANTHROPIC_AUTH_TOKEN`. Keep `ANTHROPIC_API_KEY` unset, because it would win over the token.